Legal teams can avoid re-explaining a finished redline each time it moves into another format, whether an Outlook cover note, an Excel closing checklist or a PowerPoint board summary. Anthropic attributes this to Claude operating inside four Microsoft apps (Word, Outlook, Excel and PowerPoint) while keeping context across them. Incoming matter work is handled in Outlook, where contract requests get flagged, responses and cover notes get drafted, and follow-ups get scheduled by Claude, as described in "Claude for the legal industry."